**Q: My discounted cash flow model is spitting out an implied share price that looks absurdly high. What does the dcf-model skill suggest I look at?**

Four checks are listed for this case in the dcf-model skill's troubleshooting guide in Anthropic's anthropics/financial-services repository. First, check that terminal value (the value assigned beyond the projection period) isn't more than 80% of enterprise value, or EV. Second, verify that the terminal growth rate is less than WACC, the weighted average cost of capital. Third, review whether the growth assumptions are realistic. Fourth, consider whether the margins are too optimistic. The first two are numeric tests, while the last two ask you to reassess your assumptions.